Anthropic-managed git is the git access that claude.ai sets up for a Claude Code session. Behind the self-hosted Agent Proxy (public beta), it works for github.com on runners that meet the requirements of the Anthropic git proxy. Check one trade-off first if you block GitHub hosts at the Agent Proxy: on a runner with Anthropic-managed git, more GitHub access through Anthropic can stay open despite the block, such as calls to the built-in `mcp__github__` tools.